Accepting workload authorization grants is how the operator of an MCP server and its OAuth authorization server lets agents in Claude Managed Agents in under their own identity. The feature is in beta on the Claude API and available by request. Anthropic posts a grant to the operator's token endpoint. The grant is a short-lived, signed JSON Web Token (JWT) that names the agent and the organization it belongs to. The authorization server verifies that JWT and answers with an access token for the MCP server.